**What `allowed_domains` on a listed agent can and cannot grant**

`allowed_domains` names the only hosts that `web_search` or `web_fetch` can reach. Set on an agent in the `predefined_agents` list of `subagents` in a Claude Managed Agents (beta) multiagent session, it works as an additional filter and grants nothing new. The listed agent reaches a host only if its own list covers it and the list of the session's agent covers it too. If the session's agent lists `example.com` and the listed agent lists `example.com` and `example.org`, then `example.org` remains unreachable.